**Building an application that tolerates a paused agent (self-hosted Claude Managed Agents)**

Teams that obtain self-hosted Claude Managed Agents, which is requested through the Anthropic account team, should assume that an operator may pause any agent on the server. Client code meets the pause in three places.

**Rejected requests.** Creating a session, sending a message and confirming a tool call all return HTTP `400`, with `error.details.error_code` set to `agent_paused`. Branch on that code to tell a pause from other `400` errors. The same error reaches new sessions of a coordinator, an agent that lists the paused agent as a subagent. Tool results are the exception: the server keeps accepting them, unless the request also contains an interrupt.

**A field that changes type.** For every session that hasn't ended, `status` becomes an object shaped like the agent's status instead of a string. The field is named `Status` in C# and Go. Reading it can throw an error in the C#, Java, PHP, Ruby, and Rust SDKs. This Python SDK code reads it safely:

```python
client = Anthropic()

agent = client.beta.agents.retrieve("agent_local_011CYm1BLqPXpQRk5khsSXrs")
print(agent.to_dict().get("status"))

for session in client.beta.sessions.list(agent_id=agent.id, include_archived=True):
    print(session.id, session.environment_id, session.status)
```

The agent's `status.type` shows `paused` when the pause has taken hold. The loop returns every session only for an administrator.

**Lost sandbox state.** Pausing ends the sandboxes of the agent's sessions, even idle ones, together with those of coordinators' sessions where the agent is running a command. A background process, a log, or a file written outside a `/workspace` volume doesn't return on unpause, so an application shouldn't count on finding them when work resumes.